A birdwatching journal lets users dictate sightings to Claude during a walk. The app asked for a summary when the chat held five messages, and three more came in before the answer returned. The developer now has eight messages and one summary, and has to combine them.

This is the swap step of background compaction, a beta on the Claude API (header `compact-2026-09-04`) where the summary is written while the conversation continues. When the response has `stop_reason` `"compaction"`, drop exactly the messages that were sent, counted from the front of the history, and put the returned message where they were. Every turn appended since the request went out stays after it.

For the birdwatcher, messages 1 to 5 are removed, and the history becomes the compaction block followed by messages 6, 7 and 8. With any other `stop_reason`, there is no summary and all eight messages stay.